**Troubleshooting Word output: symptoms and causes from Anthropic's docx skill**

Anthropic's docx skill tells Claude to inspect a `.docx` after writing it. The file is converted with `python scripts/office/soffice.py --headless --convert-to pdf output.docx`, turned into images with `pdftoppm -jpeg -r 100 output.pdf page`, and the images are read. File names are zero-padded to match the page count, as in `page-01.jpg`…`page-12.jpg`. The problems below have causes that the skill names. Several concern docx-js, the `docx` npm package used to create documents.

**Word refuses the file.** This has happened with files containing ZIP folder entries when opened through a cloud co-editing service. Running `zip -d output.docx '*/'` before rendering drops those entries.

**Table cells are black.** `SOLID` shading renders black; `ShadingType.CLEAR` is the value to use.

**A table breaks in Google Docs.** PERCENTAGE widths break there. Set `columnWidths` on the table and `width` on every cell, both in `WidthType.DXA`, and make the columns add up to the table width.

**Something is off with a list, image or break.** Check the script against four rules: bullets come from a `numbering` config with `LevelFormat.BULLET` and never from a typed `•`; each `ImageRun` has a `type:` such as `"png"` or `"jpg"`; a `PageBreak` sits inside a `Paragraph`; and separate `Paragraph` elements replace `\n`.

**An empty bullet appears after accepting tracked changes.** This one belongs to the view and is not a defect in the document. `pandoc --track-changes=accept` never joins a deleted paragraph to the next. `python scripts/accept_changes.py in.docx out.docx`, which uses LibreOffice, joins correctly unless an empty spacer paragraph follows. Word removes the emptied paragraph, so the place to check paragraph deletions is the XML.